**Q: I need the exact pages for reactivating Compliance API keys, so I can paste links into our team wiki.**

There are three, and the kind of key decides which one applies.

| Key | Where to re-enable it |
| --- | --- |
| Compliance Access Key (`sk-ant-api01-...`) | claude.ai, **Organization settings** > **API**: `claude.ai/admin-settings/api-access` |
| Console Admin API key (`sk-ant-admin01-...`) | Claude Console Admin keys page: `platform.claude.com/keys/admin-keys` |
| Key that works across all organizations, when the parent organization is enrolled in Centralized Management | `admin.claude.com/api-keys` |

For the third row, note that a parent organization owner does the re-enabling. Add a warning too: these steps work for disabled keys only. A deleted key returns the same 401 message, `API key has been deactivated.`, and must be replaced.